**Q: npm 12 left me with `claude native binary not installed`. I want a fix that stays fixed.**

Switch to Claude Code's native installer, in this order: install with the native installer first, then uninstall the `@anthropic-ai/claude-code` npm package. In a bash environment, the native install command is:

```bash
curl -fsSL https://claude.ai/install.sh | bash
```

The error appears because npm 12, unless its config allows it, skips the postinstall step that places the Claude Code binary. After you move to the native installer, updates no longer go through npm, so the error doesn't come back. The alternative is to stay on npm and add Claude Code to the `allow-scripts` setting in your user npm config, which applies to global npm installs.